`vault_ids` attaches vaults, which a session references for MCP credentials, and Claude Managed Agents (beta) accepts it only when the session is created. The SDK also exposes `vault_ids` as an update parameter, yet the API rejects that use with the message "Not yet supported". An existing session can have its `mcp_servers` list replaced through `sessions.update()` while it is `idle`, but its vaults are the ones supplied at creation.